A black border around the Claude interface, together with a label in the upper left corner reading "Incognito chat", tells the user that the current conversation is temporary and won't be saved to chat history or Claude's memory. To reach that state, open a new chat that isn't inside a project and look in the upper right corner of the screen for the ghost icon. Clicking the ghost turns on incognito mode.